Rocket Money is a personal finance app that tracks spending, cancels subscriptions, negotiates bills, and automates savings. Its newest product at the time of Anthropic's Q&A with the company was Rowan, a financial assistant that runs on Claude models and sits on top of the Rocket Money app. People reach Rowan by text message. In that interview, Aaron Dignan, Rocket Money's VP of Product & AI, said an in-app version was coming soon.